A Ruby developer at a stock-photo library is about to write a helper that tracks cursors, because she needs every grant that lets a pipeline reach Claude. A Python colleague's script has no such helper and still gets them all.

The Claude SDKs page through Workload Identity Federation (WIF) lists of service accounts, federation issuers and federation rules themselves, fetching further pages on demand. In Python a `for` loop is enough:

```python
client = anthropic.Anthropic()

for rule in client.organization.federation.rules.list():
    print(f"{rule.id}: {rule.name}")
```

The Ruby counterpart is `auto_paging_each`. TypeScript uses `for await`, C# `Paginate()`, Go `ListAutoPaging()`, Java `autoPager()`, PHP `pagingEachItem()` and Rust `auto_pager()`. The `ant` CLI also fetches further pages. These Admin API lists need an `org:admin` OAuth token, since Admin API keys are refused.